Future bar practice can be weighted toward past misses even when a student has no `study-plan.yaml`, because results then go to a fallback file:

```
~/.claude/plugins/config/claude-for-legal/law-student/session-history.yaml
```

Each session record holds `date`, `subject`, `type` (for example `bar-prep-mbe`), `n_questions`, `score`, `weak_subtopics` and `jurisdiction_mode`, whose value is `mixed`, `ube` or `state-specific`. These are the `session_history` entries written by bar-prep-questions, a skill in the law-student plugin of Anthropic's claude-for-legal repository.